Where should things be created in an MCP server built on TypeScript SDK v2? Clients that are shared go at module scope. Registrations go inside one function, and each call to that function produces a fresh `McpServer` instance rather than reusing an earlier one. The implementation checklist in Anthropic's mcp-builder skill (anthropics/skills) names that function `createServer()`. Its guide passes the function itself to the SDK's serving helpers:

```typescript
serveStdio(createServer);        // stdio
createMcpHandler(createServer);  // Streamable HTTP
```